**Q: I handle the error subtype inside my Claude Agent SDK message loop, my log line prints, and then the script crashes anyway with an exception. I thought checking the result message replaced exception handling?**

You need both. A single-shot `query()` in the Claude Agent SDK first yields the error result, such as one with subtype `error_max_structured_output_retries`, and afterward throws in TypeScript or raises in Python. Surround the message loop with `try/catch` or `try/except`.

Two kinds of failure can land in that handler. When the failure was an error result, your branches on `subtype` have already run by the time the exception arrives, which explains your log line. When the failure was a connection or process failure, no result message is yielded at all, so the subtype branches never run and the exception handler is the place where you see the problem.